Several sessions and backend jobs may write to the same Claude Managed Agents memory store (public beta), and an audit has to tell their changes apart. Every memory version, the immutable snapshot left by a mutation, names its actor in `created_by`, an object whose `type` is `session_actor`, `api_actor` or `user_actor`. To focus on a particular key or session, filter the version listing by `api_key_id` or `session_id`, as in this Python SDK call:

```python
versions = client.beta.memory_stores.memory_versions.list(store.id, api_key_id=api_key_id)
```